The Claude Pro plan, as listed on Anthropic's life sciences page, includes life sciences plugins and skills, file creation (docs, slides, spreadsheets and PDFs), research, Claude Code, and life sciences guides and docs. The Max plan has everything in Pro and adds 5x Pro usage every 5 hours and every week, higher output limits for all tasks, and early access to advanced Claude features. Usage limits apply, and prices and plans are subject to change at Anthropic's discretion.